Organization-scoped personal keys, which are Claude Developer API keys that act as you and work in several workspaces, can be created by organization developers and by organization admins. Service account keys have a narrower rule: creating one takes an organization admin. The organization developer role therefore covers the first kind of key but not the second.